**If I forget to supply an API key for a provider like Cohere, will GoodMem catch that before it makes the call? I assume it does some kind of check.**

Your assumption is correct. The GoodMem plugin validates SaaS provider credentials before it makes API calls, and its listing in the Claude plugin marketplace says it gives clear error messages for missing keys. The providers that GoodMem supports for embeddings, language models and rerankers include OpenAI, Cohere, Voyage, Google, Jina, Anthropic and Mistral. Configuration of the plugin can be done through environment variables or interactively in chat.